A person with deep knowledge of one field but no technical background now has a route to contribute to the AI ecosystem, according to a Vercel executive interviewed by Anthropic. The route he pointed to is agent skills, which Anthropic published as an open spec and which can be found and installed through registries such as skills.sh. The view belongs to Andrew Qu, Vercel's Chief of Software, who built skills.sh and said skills had opened that door for non-technical people.